The database is up, and Kwame needs to tell Claude apps gateway where to find it. He copied a plain address from an old project, but he wants the gateway to confirm that it is talking to the right server as well as encrypting the traffic.

Claude apps gateway, the private endpoint that Claude Code users sign in to, takes a Postgres connection string. Anthropic's AWS example reads the private RDS endpoint and ends the string with `sslmode=verify-full`:

```bash
aws rds wait db-instance-available --db-instance-identifier claude-gateway-db
DB_HOST="$(aws rds describe-db-instances --db-instance-identifier claude-gateway-db \
  --query 'DBInstances[0].Endpoint.Address' --output text)"
GATEWAY_POSTGRES_URL="postgres://gateway:${PGPASS}@${DB_HOST}:5432/claude_gateway?sslmode=verify-full"
```

`PGPASS` is the master password generated for the `gateway` user, and the wait can take several minutes. With `sslmode=verify-full`, the gateway encrypts the connection and verifies the RDS server certificate's chain and hostname. These commands come from a working example, not a supported production deployment.